**Briefing: Anthropic's Claude Code Webinar for Semiconductor Teams**

*The session.* "Claude Code for Semiconductor Teams: Live AMA with Anthropic's Applied AI Team" is a webinar from Anthropic that is available on demand. It takes the form of an open AMA, short for ask-me-anything. Anthropic's invitation tells attendees to bring their questions and to ask about three things: what is working, what is not, and where Claude's capabilities are heading.

*The speakers.* Three Anthropic staff members are featured. Eric Burns is listed under Applied AI, Mahima Rupakula under Applied AI, Hardware Design, and Jeff Garcia under GTM.

*The audience.* Anthropic built the session specifically for semiconductor engineers and leadership. The invitation names people who work in design, in verification and in physical implementation, along with those who are driving AI innovation across their organization.

*The premise.* Anthropic's description of the webinar claims that leading hardware and software engineering teams are moving beyond autocomplete. In Anthropic's account, these teams are building AI-native semiconductor workflows with two effects: they compress SDLC (software development life cycle) timelines, and they accelerate manufacturing R&D (research and development). Attendees are invited to learn how those teams are making that move.